An in-house lawyer at a furniture importer has spent the week reviewing supplier agreements with Claude and is about to write her own reusable instructions for the job. She wonders whether someone else has already done that work.

The related-skills-surfacer skill, run as `/related-skills-surfacer`, is made for that moment. It belongs to the legal-builder-hub plugin in Anthropic's claude-for-legal GitHub repository, the plugin for finding and installing community legal skills. The surfacer looks at recent activity in the other plugins, matches it against the registry of community skills, and suggests one that relates. Its stated reasoning is that "The community might have built the thing you're about to build." When it finds something relevant, it mentions the skill once, briefly and non-intrusively, in the form "You've been doing X — community has a skill for Y that's related."